Sometimes a clinician names a particular subtype for which ICD-10-CM offers no dedicated code. That is the sole situation for an "other specified" code, the kind ending in .8 or .59. A note that is silent on subtype falls outside it and takes an unspecified code. Anthropic's Claude for Healthcare plugin draws this distinction in its diagnosis-coding skill, the icd10-cm-skill.